Before relying on summarized history in an agent built on Claude Fable 5.1, you can prove that recent reasoning carries over. Exchange a few messages with thinking enabled. Ask the Claude API to summarize the early ones (compaction, beta header `compact-2026-09-04`) and hold back a turn containing thinking. Then build a request from the returned block, that held-back turn and a fresh `user` message, and examine what comes back. The setting that turns a broken block into a visible failure is `thinking.block_binding.prefix_mismatch_behavior: "error"`, enabled by `thinking-binding-controls-2026-08-01`.